**Q: I typed the wrong details into my Claude custom connector. I've been hunting for the edit button for ten minutes. Where is it?**

Editing works by replacement: you need to remove the custom connector first and then re-add it with the updated details. For your own connector, go to your connectors, select it in the "Connectors" section, open its three-dot menu, choose "Remove," and follow the prompts. On a Pro or Max plan, add it back through "+ Add," then "Add custom connector," entering the correct remote MCP server URL and sign-in settings. For a Team or Enterprise organization's connector, an Owner or Primary Owner can do both steps in Organization settings > Connectors, as can Enterprise users whose custom role includes Manage access to Libraries.